**Q: We have two hooks in Claude Code that both match our `issue-tracker` MCP server. One fills in the form and the other sometimes refuses. What does the server end up hearing when they disagree?**

It hears `decline`. When several `Elicitation` hooks match the same request (an elicitation is an MCP server's mid-task request for user input), a decline from any one of them overrides an `accept` or a `cancel` from another. In your setup, the form values from the first hook don't prevail whenever the second hook refuses.

Remember that a hook can decline in three ways: returning `"action": "decline"`, exiting with code 2, or printing a top-level `"decision": "block"`. If an auto-answer hook appears to have no effect, look at whether another matching hook is declining by one of those routes.